A beekeeper's hive-log app turns inspection notes into summaries with Claude, and its HTTP timeout and client objects are built in several files. Planning the upgrade to the `anthropic` Python SDK 1.x, the developer wants to know how much editing is unavoidable.

Since 1.x runs on `httpx2`, an API-compatible fork of `httpx`, an application has two routes. The first edits imports so that objects bound for the SDK come from `httpx2`, for instance `import httpx2 as httpx` in a module that uses it only for the SDK. The second leaves those files alone and redirects the whole process once:

```python
import httpx2

httpx2.alias_httpx()
```

From then on `httpx` resolves to `httpx2` and `httpcore` to `httpcore2`, with no further edits. The alias must run before anything imports `httpx` or `httpcore`. It is for applications only, so a library takes the first route.